**What happens after clicking a link to a Claude organization**

Landing straight in the Claude chat interface after clicking an admin's link means the person already belongs to that Team or Enterprise organization. A newcomer is asked to log in or sign up if necessary, and their email domain is then compared with the allowed domains. A match normally brings automatic membership in the lowest seat tier available, although a reached seat limit or, on some plans, a university address can mean waiting for an admin. This flow is joining via invite link.